**Q: I'm new to Managed Agents and looking at the knowledge-wiki quickstart. Am I right that I don't write the orchestration myself, and an agent does it?**

Yes. The knowledge-wiki quickstart in anthropics/claude-quickstarts builds its wiki in one Managed Agents session running one dynamic workflow. The notebook sends a single message that states the goal and names the agents, and the lead agent writes the workflow from it. You can inspect the result afterward. Once the run is over, the notebook's "Check what ran" step asks the lead agent to print the workflow it wrote, and it sets that printout beside the platform's records so the two can be compared.